Release manager Sofia built a Claude Code helper that drafts long changelogs from a list of merged work. Brief drafts come out whole, but the longer ones keep ending partway through at roughly the same length.

Her helper is a mod, a plugin with event hooks, and it requests the text through the mods API method `$.model.complete`. That method has a `maxTokens` setting, the cap on how many tokens the reply can use. The default is 1024, which is what she gets when she leaves it unset.

Sofia should set `maxTokens` to a value that fits the changelogs she expects. It can be raised up to 64,000 or the model's output limit. To see exactly where the option goes, she can search her mod's type declarations for `model: {`, which lists that namespace's methods.